A newly founded consumer protection clinic has little paperwork yet. Its director can find six documents to share during setup and asks whether the AI tool is still usable. With Anthropic's legal-clinic plugin it is, with limits. When a professor shares fewer than ten documents in `/legal-clinic:cold-start-interview`, the one-time setup, the skill flags the practice profile as LIMITED DATA.

The plugin still works, but three commands have less to draw on. The student onboarding command `/ramp` is thinner and teaches the commands without the clinic's specific procedures. `/draft` falls back to state defaults instead of the clinic's local formatting. `/client-letter` uses generic templates instead of matching the clinic's voice. To avoid the flag, the director needs to reach ten documents; the interview's target is ten to twenty.